A member-owned Plugin's shares arrive from the Claude API in pages of 20 unless the caller asks for another size between 1 and 100. Alongside the `data` array, every response carries `next_page`, which is either null or a token like `page_MjAyNi0wOS0xNlQxNDowNTowOVo`. Sending that token in the following request retrieves the next page. On List Plugin Shares, the Plugins API endpoint `GET /v1/organizations/plugins/{plugin_id}/shares` for Claude Enterprise organizations, the page size goes in the `limit` query parameter and the token goes in `page` (at most 2048 long).